**String similarity versus Claude for entity resolution**

String similarity is the traditional way to do entity resolution, the job of deciding which names refer to the same real-world entity. It uses measures such as edit distance or Jaccard on tokens, combined with blocking rules. The approach handles typos but fails on aliases like "Edwin Aldrin" and "Buzz Aldrin", which name one person. The Claude Cookbook knowledge graph guide replaces these heuristics by asking `claude-sonnet-5-5`, through the Anthropic Python SDK, to cluster the extracted entities, with a separate request for each entity type.